The intake summary from the client-intake skill in Anthropic's claude-for-legal legal-clinic plugin is labeled "[AI-ASSISTED DRAFT — requires student analysis and attorney review]". Under the label is a privilege and confidentiality notice. It says the summary derives from client communications that may be privileged, confidential or both, and inherits their privilege status. Distributing it beyond the privilege circle, including outside the clinic, can waive privilege. The notice directs the reader to keep the summary in the clinic's privileged file store, mark it appropriately and make distribution decisions with the supervisor.